**Java 17+ and a brew command for Kotlin support in Claude Code**

Java 17 or later is the prerequisite for getting JetBrains-powered Kotlin language intelligence in Claude Code. With that requirement met, the setup step is a single brew command:

```
brew install JetBrains/utils/kotlin-lsp
```

This installs the Kotlin LSP CLI, the command-line tool needed to use the Kotlin LSP plugin from the Claude plugin marketplace.